Two companies see the same notice on the Security posture page in claude.ai: "This attestation may have a comment that couldn't be loaded." At a bike-rental startup, it vanishes after a refresh. At a publishing-software shop, the whole team keeps seeing it.

The message has more than one cause. In the first, the page could not load the comments for one person. A reload can end the message, and another member might load the page without it.

In the second, the page cannot load one stored comment. The page loads all of an organization's comments together, so every member then gets the message. A reload might not end it, and the page does not indicate which comment is at fault.

The publishing team should contact its Anthropic account team and leave its attestations uncleared, since clearing deletes comments permanently and might not end the message.